**Uninstalling Claude Code**

Uninstalling Claude Code has no single universal procedure. The steps follow the installation method, so a native installation, a Homebrew cask, a WinGet package, an apt, dnf, or apk package, and a global npm package each have their own removal commands. After those steps, the `claude` command may still run. The likely explanations are a second installation of Claude Code or a shell alias left over from an older installer, which then needs to be found and removed.